**Opus or Fable as the advisor: how do I decide?**

*One of our services runs on Claude Sonnet and another on Claude Haiku.*

With the advisor tool (beta), the choice starts from the executor, meaning the model that does the task and consults the advisor mid-generation.

For the Sonnet service, if it handles complex tasks, an Opus advisor keeps total cost similar or lower, and a Claude Fable 5.2 advisor gives the largest quality lift.

For the Haiku service, either an Opus or a Fable advisor provides a step up in intelligence. Plan for higher cost than Haiku alone, but lower cost than switching the executor to a larger model.

Results vary by task, so evaluate each pairing on your own workload.